**Our router picks among several Claude families. I figured citable search results were an Opus-only thing, so what should the allowlist contain?**

Five families support `search_result` blocks, the content type that lets Claude cite your own documents, so the allowlist is much wider than Opus:

- **Opus:** `claude-opus-5-6`, `claude-opus-5-5`, `claude-opus-5`, `claude-opus-4-8`, `claude-opus-4-7`, `claude-opus-4-6`, `claude-opus-4-5-20251101`
- **Sonnet:** `claude-sonnet-5-6`, `claude-sonnet-5-5`, `claude-sonnet-5`, `claude-sonnet-4-6`
- **Haiku:** `claude-haiku-5-5`, `claude-haiku-4-5-20251001`
- **Fable:** `claude-fable-5-2`, `claude-fable-5-1`, `claude-fable-5`
- **Mythos:** `claude-mythos-5-2`, `claude-mythos-5-1`, `claude-mythos-5`, `claude-mythos-preview`

That makes 20 model IDs. Two of them, `claude-opus-4-5-20251101` and `claude-haiku-4-5-20251001`, include a date suffix, so copy those strings in full when you build the router's list.